**Defining who may join a trial: where the instructions live**

A trial protocol must say who can enroll, who cannot, and how participants are found and kept. Claude is told to spend 100 lines on inclusion criteria, 60 on exclusion criteria, 20 on lifestyle considerations, 20 on screen failures and 30 on recruitment and retention strategies, numbered 5.1 through 5.5. Together they form a critical Study Population chapter, Section 5, with a headline target of 200 lines. These instructions come from `references/02-protocol-foundation.md`, the Step 2 Clinical Protocol Foundation subskill of the clinical-trial-protocol skill in anthropics/healthcare, Anthropic's GitHub repository.